A library consortium's agent collects catalog records from publishers' websites. Its admin screen shows the name of each downloaded file and the title of each open tab exactly as received, because the developer only thought of the page body as outside content. The agent runs on the beta browser toolset of the Claude TypeScript SDK, which lets a model such as `claude-sonnet-5-5` read and operate webpages through a driver.

Everything a page returns has to be handled as untrusted. That covers page text, screenshots, console entries, network entries, tab titles, and download names. The same care applies to approval prompts: when a `confirm` callback shows a person the page's URL and the call's input, it should first escape every character outside printable ASCII, since both can carry text from the page. Python SDK drivers follow the same rule.